**Q: How do I see which RBAC Groups have Claude Code managed settings, and which of them takes precedence?**

Call the list endpoint of the beta Claude Code Managed Settings API on the Claude platform:

```
GET /v1/organizations/claude_code/managed_settings/rbac_groups
```

The response lists the RBAC Groups that have Claude Code managed settings, sorted highest precedence first, so the group at the top of the list has the highest precedence. For the settings of one specific group, use the per-group path, `GET /v1/organizations/claude_code/managed_settings/rbac_groups/{rbac_group_id}`. The group order itself, together with the organization's managed settings mode, is available from `GET /v1/organizations/claude_code/managed_settings/configuration`.